Semantic and keyword search belong to ~~knowledge base, while queries on accounts, contacts and opportunities belong to ~~CRM. Task search and typeahead search go with ~~project tracker, and file search and document fetching with ~~cloud storage. Message search appears twice: under ~~email, alongside reading individual emails, and under ~~chat, alongside reading channels and threads. These six `~~` names are placeholders for categories of connected tool, and the mapping is set out in the source-management skill of Anthropic's Enterprise Search plugin.